**Whatever happened to sending tasks from my phone to the Desktop app?**

*Q: A while back I could text a task from my phone and a Claude Code session would spin up in the Desktop app. I think it was called Dispatch. I can't find it anymore. Did it move somewhere?*

A: It didn't move. Dispatch is a retired Claude Code feature. While it existed, it took tasks you sent from your phone and started Claude Code sessions for them in the Desktop app. For working from a phone today, two other things are relevant. You can start a cloud session, which runs on cloud infrastructure instead of your machine, from the Claude mobile app. To reach a local session (one in your terminal, IDE, or the Desktop app with **Local** selected) from another device, use Remote Control.